A consultant at a boutique firm needed client decks that looked and read like the firm's own, but Claude's first drafts used different phrasing and layouts. Anthropic suggests two ways to give Claude Opus 5.5 a house style. One is to paste the brand or writing guidelines straight into the request. The other is to point Claude to the best existing decks and ask it to match them. Those decks could sit in a Google Drive folder that Claude reaches through a connector, a link between Claude and a person's files and systems. Anthropic also says to expect a few rounds before the result is exactly right, so the consultant should plan on reviewing a draft, noting what is off, and asking for revisions.